The team behind a customer-support chatbot has opened a ticket titled "add support for AI marking." They expect to add a flag to each Claude API request and update the code that parses replies, and they have set aside part of a sprint for it.

Most of that ticket can be closed. Anthropic's text watermark, carried by text from supported Claude models, needs no change to requests and no change to response handling. One check remains if the team relies on the watermark: whether their requests set the sampling parameters `temperature`, `top_p`, or `top_k`. On Claude Opus 4.6, Claude Sonnet 4.6, Claude Opus 4.5, Claude Sonnet 4.5, Claude Haiku 4.5, and Claude Opus 3 (model access on request), a non-default value for any of them means the output might not carry the watermark. On those models the team should omit all three.